"AI Fluency for educators" is a course on Claude Academy. It helps three groups (faculty, instructional designers, and education leaders) apply the 4D AI Fluency framework to their work. The four Ds are Delegation, Description, Discernment, and Diligence. The course applies them in three areas: course design, learning materials, and teaching practice.